`--tools` and `--allowedTools` are Claude Code startup flags that can bring back the Glob and Grep search tools on macOS, Linux, and WSL, where both are left out by default. The flags behave differently. With `--tools`, you get only the ones you list. With `--allowedTools`, naming either `Glob` or `Grep` restores both. The equivalent Agent SDK options work as well. An allow rule placed in a settings file doesn't have this effect.